# `anthropic.messages.create`: one name, two spans

`anthropic.messages.create` names both halves of a request in an OpenTelemetry trace of the Messages tool runner, the Anthropic SDK helper that runs your tools and sends their results back to Claude. The outer span is a client span from the SDK, and it holds a server span from the Claude API. Client spans come from the SDK in your application, as do the `anthropic.messages.tool_runner` and `anthropic.custom_tool_use` spans. None of these three kinds appears until SDK tracing is set up.